**Q: If my agent never reads anything an outsider could have written, can I approve it fast? That's how I understood Anthropic's advice.**

That matches it. The first of the four questions Anthropic uses to assess an agent's risk is "What untrusted content does it ingest?" Deputy CISO Jason Clinton says that if the answer is "nothing," the agent-specific risk is near zero and reviewers should move quickly. Check the definition before giving that answer, however. In Clinton's CISO guide to agentic AI, untrusted means anything an attacker could plausibly write or alter. That includes outside email, the open web, third-party documents and public repositories, so an agent that reads any of those does ingest untrusted content.